Does your Claude API organization trust GitHub Actions tokens already? If so, bring the existing issuer under Terraform by importing it, keep its current name in `name`, and use the Claude Console for any later edit when the issuer backs an `org:admin` rule. If not, declare a new one. In both cases the Anthropic Terraform provider resource is `anthropic_federation_issuer`, with `issuer_url = "https://token.actions.githubusercontent.com"`; the signing keys are fetched through OIDC discovery.